Talking to an Anthropic account representative, or to sales at https://claude.com/contact-sales, is a way to get limits raised that every organization on Claude Models on Google Cloud (Anthropic managed) has. For some it is the required way. If the Claude Console offers **Contact sales** on the **Rate limits** page, or sending the **Request higher limits** form produces an error, check for three configurations that rule the form out: CMEK (customer-managed encryption keys) turned on, a zero data retention (ZDR) arrangement, or HIPAA readiness enabled.